A manufacturer keeps a parts-lookup service behind its firewall, exposed through an MCP server that only internal machines can reach. Its maintenance agent, built on Claude, needs to query stock levels. For now an engineer copies the numbers into each prompt by hand.

Self-hosted sandboxes in Claude Managed Agents (beta) offer a direct fix. The environment worker, a process on the manufacturer's own infrastructure that runs the agent's tool calls, can serve custom tools: tools the company supplies itself. Those can include tools from an MCP server inside the network.

The engineer wraps the MCP server as custom tools that the worker serves. This skips MCP tunnels, the separate feature that controls how Anthropic reaches MCP servers in your network. Tool inputs and outputs still flow to Managed Agents on Anthropic's side, so Claude receives the stock figures and decides what to do next.